The `betas` argument of `client.beta.user_profiles.update` in Anthropic's Python SDK is where you pass `platform-efs-attestation-2026-11-05` when marking one of your customers as eligible for zero data retention (ZDR). For this update, both the SDK and the CLI expect you to call the beta method and supply the beta yourself. Without the beta header, the Claude API returns `400`. Replace both IDs with your own:

```python
import anthropic

client = anthropic.Anthropic()

profile = client.beta.user_profiles.update(
    "uprof_011CZkZCu8hGbp5mYRQgUmz9",
    policy_attestations={
        "efs_edc_20261119": {
            "type": "list",
            "eligibility_list_id": "elst_011CZkZEw1jJdr7oATSiWoB2",
        },
    },
    betas=["platform-efs-attestation-2026-11-05"],
)

print(profile.policy_attestations)
```

The printed value shows the mark.